**One container's calendar: the Claude code execution tool over a month**

The code execution tool lets Claude run Bash commands and edit files in a sandboxed container. Following one container through time shows how its three clocks differ.

*Day 0, 09:00.* A request to `claude-opus-5-6` includes the tool, and Claude writes `/tmp/totals.csv`. The response carries a top-level `container` object with an `id` and an `expires_at` timestamp. The 30-day lifetime starts now, at creation.

*Day 0, about 09:05.* No further requests arrive. After roughly 5 minutes of inactivity the container is checkpointed. It is not thrown away.

*Day 12.* A Python SDK request names the stored ID, which restores the container with its file:

```python
response = client.messages.create(
    container=saved_container_id,
    model="claude-opus-5-6",
    max_tokens=4096,
    messages=[{"role": "user", "content": "Sum the rows in '/tmp/totals.csv'"}],
    tools=[{"type": "code_execution_20250825", "name": "code_execution"}],
)
```

This tool version preserves files. Python interpreter state also survives between requests when the application uses `code_execution_20260120` or later together with programmatic tool calling. Claude Haiku 4.5 accepts those newer versions but offers neither REPL state persistence nor programmatic tool calling, so there they behave like `code_execution_20250825`.

*Any day in between.* The `expires_at` value is a shorter, rolling timestamp. It does not report the 30-day limit, so it cannot tell the application when the container is gone for good.

*Day 31.* The container has expired. A request that references its ID returns an error, and nothing is restored. Sending the request again without the `container` parameter creates a new container, which does not contain `/tmp/totals.csv`.